**A 404 does not prove that a local session never existed**

Nonexistence is one of four reasons the Compliance API answers 404 Not Found for a Claude Enterprise session from a user's machine, and the response does not say which applies. The others are zero data retention being in effect for the session, every call having aged past retention, and the session belonging to an organization the key cannot read, another parent organization included. Malformed IDs produce 400 Bad Request instead. A successful call yields the bare metadata object seen in list results, without a transcript, from `GET /v1/compliance/apps/sessions/local/{session_id}`.